An infrastructure contractor is building a thin relay that sits between a client's developers and Amazon Bedrock, with Claude Code pointed at it through `ANTHROPIC_BEDROCK_BASE_URL`. The client's one demand is that long sessions stay as fast and cheap as a direct connection.

The requirement comes down to prompt caching and the `cache_control` markers that Claude Code places in its requests. When traffic passes through an LLM gateway, a custom `ANTHROPIC_BASE_URL` or a cloud provider base-URL override such as `ANTHROPIC_BEDROCK_BASE_URL`, what stays cached depends on how the gateway treats those markers.

The relay should forward them unchanged. Then both the conversation and the system context block that Claude Code appends mid-conversation, such as file-change notices, cache the same as at the provider's own endpoint. The relay should also not convert block-form system content to a plain string, which drops the marker.